Lucia, a staff engineer at an e-commerce company on a Claude Enterprise plan, wants Claude to comment on the team's GitHub pull requests. She is a regular member of the Claude organization and asks who has to be involved to switch it on.

The feature is Code Review for Claude Code, and enabling it takes two kinds of access. First, the person must be an Owner or Primary Owner of a Team or Enterprise plan. Second, that person also needs permission to install GitHub Apps in the company's GitHub organization. Someone holding both enables Code Review once for the whole organization and selects which repositories to include. Lucia should therefore ask an owner who has that GitHub permission. Code Review isn't available if the organization has zero data retention enabled.